**Question:** In the Anthropic C# SDK I set an optional property with a ternary that falls back to `null`. That's the same as leaving it out, right?

**Answer:** Only on some properties. The SDK's contributor guide warns about this pattern:

```csharp
Prop = cond ? value : null
```

On most optional properties it is harmless, because the `null` assignment is simply ignored. On properties that the OpenAPI spec marks nullable, such as `ContextManagement`, `CacheControl` and `Container`, the assigned `null` goes out on the wire as `"prop": null`. The API may treat that differently from an omitted property.

Request models are immutable, so the guide says to build the request once and use `with` for conditional additions.